**`KeySource` in an MCP App election (TypeScript)**

`KeySource` is a `"server" | "client"` type that tags the election key of an MCP App widget in Claude, where copies of a widget compare keys so that older ones disable themselves. The `keySource` variable starts as `"client"`. The first line of `isYounger`, which tests whether a peer is newer, returns `false` when exactly one side holds a server key. Otherwise the function compares `orderKey`, then `seq`, then instance ID.

```ts
type KeySource = "server" | "client";
let keySource: KeySource = "client";

function isYounger(other: { orderKey: number; seq?: number; instanceId: string; keySource: KeySource }) {
  if ((other.keySource === "server") !== (keySource === "server")) return false;
  // keyFinalized guards every call site, so orderKey is set by the time this runs.
  if (other.orderKey !== orderKey) return other.orderKey > orderKey!;
  if (other.seq != null && seq != null && other.seq !== seq) return other.seq > seq;
  return String(other.instanceId) > String(instanceId);
}
```